A production planner hears that the buyer picked a supplier for sheet-metal enclosures yesterday. He checks the ERP for an order and finds none, and this morning a cheaper bid has arrived late. He wants to know where things stand.

In Claude for Manufacturing, the selection record made by the `supplier-quote-request` skill covers the buyer's decision and nothing else. It is not a purchase order, and nothing is written to the ERP, which explains his empty search. It is not an award notice either: nothing goes to any supplier until the buyer sends a drafted one.

The late bid does not overturn anything automatically. The plugin's `approval-gates.md` file says a restated or late bid that arrives after the decision is shown, and the record is not changed unless the buyer decides again. Yesterday's choice stands until the buyer states a new one.